One month of page and no-page decisions per file, with the most recent entry at the top: that is how Anthropic's On-Call Kit organizes its record of paging decisions. When a month is over, the file moves into a `paging-log/` directory under a year-and-month name, `paging-log/{{YYYY-MM}}.md`, and logging continues in a newly started file. The working file that gets rotated this way is `paging-log.md`, whose template in the anthropics/oncall-kit repository gives the instruction "Rotate monthly: move to paging-log/{{YYYY-MM}}.md, start fresh."